`is_error: true` marks the tool result that Claude receives when a Model Context Protocol (MCP) tool returns something the Claude API doesn't support, such as a resource link or an unsupported MIME type. This applies in the Anthropic TypeScript SDK to tools created by the beta helper `mcpTools()` and run by `anthropic.beta.messages.toolRunner()`. The runner sends that result in place of throwing `UnsupportedMCPValueError`, the exception that `mcpMessages()` and `mcpResourceToContent()` raise for the same kinds of values.